A Claude Code session on a self-hosted runner can write git configuration that names a file system monitor, a hooks path or a gpg program, and a script that later runs git in that repository could execute them with its own privileges. Command-line `-c` overrides block those three routes. They leave a repository's `credential.helper` and `pushurl` in force, plus `core.sshCommand` on runners older than v2.1.280. Turning signing off means rescue commits are unsigned even with `--configure-git`. Anthropic's example `post-session` hook (public beta, Team and Enterprise plans) packs the overrides into a shell function named `g`:

```bash
g() { git -c core.fsmonitor=false -c core.hooksPath=/dev/null \
        -c commit.gpgsign=false "$@"; }
```